When a client engagement is finished, the privacy-legal plugin in Anthropic's claude-for-legal repository retires its workspace by relocating the folder from `matters/<slug>/` to `matters/_archived/<slug>/`. Ahead of the move, the plugin's matter-workspace skill verifies that the folder is present and records a "Closed" entry, dated today, in that matter's `history.md` event log. One further step is conditional: only where the retired matter was the active one does `Active matter:` change to `none — practice-level context only`. The subcommand that carries out this archiving is `/privacy-legal:matter-workspace close <slug>`.